A platform administrator at a logistics firm hears the same complaint twice in one morning. Engineers start three Claude Code instances, return after a while, and find two of them paused, asking permission to run a routine command. One team also keeps its scripts in a plain folder with no version control.

Parallel sessions in Claude Code, which are full instances each working a separate task, have two infrastructure needs. The first is a Git repository, because isolation comes from worktrees, separate checkouts on their own branches. The team with the plain folder needs a repository before going further. The second is permission settings tuned so that sessions are not waiting on approval prompts for commands the organization considers safe. The administrator tunes the settings for those safe commands, and permission settings in the repo apply to all sessions.